**Do I need to scrub old advisor results out of the transcript before sending a request that no longer offers the advisor?**

Scrubbing isn't needed. With the Claude API advisor tool, `advisor_tool_result` blocks left in the history cause no error when a later request omits the tool, provided that request still sends the `advisor-tool-2026-03-01` beta header. The model cannot call the advisor on that turn.

A 400 can still come from two other causes. One is a pending advisor call (after `pause_turn`, or `tool_use` in the same turn). The other is that removing the tool edits `tools` and invalidates earlier thinking blocks. Where the history-editing check is enforced (every account on Claude Opus 5.6, Claude Sonnet 5.6, Claude Fable 5.2 and Claude Mythos 5.2), that returns a 400 unless `thinking.block_binding.prefix_mismatch_behavior` is `"drop_block"` (beta `thinking-binding-controls-2026-08-01`) on that request and all later ones.